A bioprocess technician wants his converted cell counts to show how cells were classified: the staining method, how far the sample was diluted, and which size range counted as a cell.

In the Allotrope Simple Model (ASM), such processing parameters belong in `data-processing-document`. The field classification guide of the instrument-data-to-allotrope skill (Bio-Research plugin, anthropics/knowledge-work-plugins) shows this example:

```json
{
  "cell-type-processing-method": "trypan blue exclusion",
  "cell-density-dilution-factor": {"value": 2, "unit": "(unitless)"},
  "minimum-cell-diameter-setting": {"value": 5, "unit": "µm"},
  "maximum-cell-diameter-setting": {"value": 50, "unit": "µm"}
}
```

`cell-type-processing-method` names the method as a string. `cell-density-dilution-factor` carries the unit "(unitless)". `minimum-cell-diameter-setting` and `maximum-cell-diameter-setting` give the size limits in µm. The values shown are the guide's examples. The document accompanies the results stored under `processed-data-aggregate-document`.